**Recognizing incident and update emails from Anthropic**

Administrators hear about service incidents and product updates through email from Anthropic. Two details identify these messages. The sending address matches the one that emailed sign-in links come from, so an administrator who has received such a link has already seen it. The displayed sender is the product's own name, **Claude for Government**.